"Escape untrusted input" is a rule in Anthropic's Claude for Legal dashboard template that applies to every dashboard, every time. Each value that came from outside the session must be HTML-escaped before it lands in the document. The template lists OSS (open-source software) package and license fields from third-party manifests, counterparty contract text, diligence findings, vendor names, matter descriptions and any string supplied by a user or a VDR (virtual data room). The characters `&`, `<`, `>`, `"` and `'` become entities in table cells, summary lines, chart labels and tooltip text.